**How to Prepare for Your First MCP Contribution: Four Ground Rules**

Before you open an issue, join a call or submit code to the Model Context Protocol (MCP) project, work through these four checks.

1. **Read the Code of Conduct.** Its reach is the whole project: every repository, every channel and every meeting. A Discord message in `#general` and a remark during a working group call are covered just as a GitHub comment is.

2. **Note whether AI helped you.** Contributors are required to disclose any AI assistance. The word is "any", so if an AI tool drafted your issue text or helped with your code, say so.

3. **If an AI agent acts for you, check `AGENTS.md`.** An agent that contributes to MCP has to follow this file, which sits in the `modelcontextprotocol/modelcontextprotocol` repository at https://github.com/modelcontextprotocol/modelcontextprotocol/blob/main/AGENTS.md. It restricts the circumstances in which agents may open issues and pull requests, so read it before letting an agent file anything.

4. **Know the license that your work will carry.** MCP uses two licenses for contributions. Code and specifications come under Apache-2.0. Other documentation comes under CC-BY-4.0.

Steps 2 and 3 are separate obligations. Disclosure concerns AI assistance with a contribution, while `AGENTS.md` is addressed to AI agents and governs when they may open issues and pull requests.